# Design note: listing plugins from other git repositories in Claude Desktop on 3P

A plugin marketplace (`marketplace.json`) for Claude Desktop on 3P doesn't have to hold every plugin that it lists, because a plugin's `source` can name a separate git repository. Three questions shape the design.

**Where can the repository live?** For a git-hosted marketplace, the choices are the marketplace's own git host, `github.com`, `gitlab.com` and `bitbucket.org`. A repository outside the organization's control should be listed with a full commit SHA in the `sha` field of `source`.

**Which credential does the clone use?** The marketplace credential, meaning the credential configured for the marketplace, goes only to repositories on the same git host as the marketplace. Where many organizations share a host, as on `github.com`, the owner must match too. A marketplace and a plugin repository that are both on `github.com` under `acme-corp` qualify, and a plugin under a different owner doesn't. An HTTPS-hosted marketplace can also list a git repository, but Claude Desktop clones it with no credential. The perimeter firewall has to allow that repository's host, and devices running a version before 20.12914.0 need Git.

**Does the plugin install automatically?**

| Marketplace | Behavior |
|---|---|
| The organization's git marketplace, with a credential and no pin | A plugin without `sha` installs at its newest commit |
| Other marketplaces, including Anthropic's | Automatic installation requires a full commit SHA in `sha`, and users can still install the plugin themselves |
| HTTPS marketplace listing a git repository | Automatic installation requires a full commit SHA in `sha` |